**A hard-coded 1,568 in vision code**

Search image-handling code for 1,568 before moving to Claude Sonnet 5.6. That number was both the long-edge pixel cap and the visual-token cap on Claude Haiku 4.5 and Claude Sonnet 4, 4.5 and 4.6. Left inside a routine that rescales points or bounding boxes, it can misplace them, and nothing fails to signal the problem. Budgets change as well: a 2,000×1,500 image needs roughly 2.5 times the tokens. The replacements are the Claude Sonnet 5.6 per-image limits, 2,576 pixels on the long edge and 4,784 visual tokens.